Whether the goal is to start a Rill business intelligence project from nothing and iterate on it, or to change one that already exists, an agent works with Rill's resource types: models, metrics views, canvas dashboards, explore dashboards, connectors and themes. Deep knowledge of those six is what the Claude marketplace listing says an agent gets from the Rill plugin.